**I took a few Claude Academy courses on my own and now want them counted at work. Is it all or nothing? And will my manager see how badly I did on that first quiz?**

You choose course by course. On the Your learning page, a banner shows how many of your courses count elsewhere and offers to move them to your organization. The confirmation step lists each course, you pick the ones to move, and nothing moves until you confirm. Courses can't be moved between Claude accounts with different email addresses.

After the move, people who can view your organization's reports see those courses along with your progress and dates. Quiz scores are never shared, so that first result stays with you.